Only admin-approved, published workflows are used when employee requests get resolved in Slack or Microsoft Teams on the Serval platform. The component that does the resolving is Serval's help desk agent. Serval, which is listed on Claude Marketplace as a service management platform powered by Claude, states this condition in its listing, tying what the agent does in chat to what admins have already signed off on.